A Discord trivia bot is built on Python's asynchronous style, and its author wants Claude's commentary to show up while it is being written. The current workaround pushes each Claude call onto a separate thread, on the assumption that incremental output only works in blocking code.

The Anthropic Python SDK allows both synchronous and asynchronous streams of Messages API responses, so the bot can use an async stream and drop the thread workaround. Streaming here means that the response arrives incrementally as server-sent events instead of all at once.

If the trivia project later adds other components, the options differ by language. The TypeScript SDK, like the Python SDK, offers multiple ways of streaming. The PHP SDK provides streaming through `createStream()`. Each SDK's own documentation has the details.